Customers of a scuba shop keep asking for a printable trip briefing. Today the shop's developer takes Claude's text, pastes it into a web page and prints that page to a file by hand before every charter.

The Claude API can produce the file itself. Anthropic provides a pre-built Agent Skill, a package of task expertise for Claude, that generates PDF documents. Its identifier is `pdf`. The developer lists it under `container` in a Messages API request and enables the code execution tool, which Skills require, on a model that supports that tool. With the Python SDK and Claude Opus 5.6 (`claude-opus-5-6`):

```python
response = client.messages.create(
    model="claude-opus-5-6",
    max_tokens=16000,
    container={
        "skills": [{"type": "anthropic", "skill_id": "pdf", "version": "latest"}]
    },
    messages=[{"role": "user", "content": "Create a PDF briefing for a two-dive reef trip"}],
    tools=[{"type": "code_execution_20260521", "name": "code_execution"}],
)
```

Here `type: "anthropic"` marks the Skill as Anthropic-managed, and `version: "latest"` picks the most recently published version.